`Disconnect` is the control shown for each Slack workspace connected to Claude Tag, Claude working in a team's Slack channels. It sits under `Connected workspaces` on the `General` tab of the Slack page, the organization-wide root of the Claude Tag admin settings. Using it begins deleting that workspace's Claude Tag data right away. The organization's access bundles, which hold the credentials and repositories that Claude Tag can touch, stay in place after the disconnect.